**How to answer computer toolset calls by hand**

This procedure applies to a Claude API application that declares `{"type": "computer_toolset_20260801"}` in `tools` and handles the calls itself. The computer toolset is the GA form of computer use, in which Claude drives a desktop that your application runs.

1. **Collect every call in the turn.** Each call is a `tool_use` block. Its `name` is the member tool, for example `screenshot`, `left_click`, `type` or `zoom`, and it carries `"toolset_name": "computer"`. Claude often sends several such blocks in one turn, so loop over all of them.
2. **Dispatch on `name`.** The toolset has 17 members and all of them, `zoom` included, start out enabled. To remove one, add a `configs` map to the tool entry:

```json
{"type": "computer_toolset_20260801", "configs": {"zoom": {"enabled": false}}}
```

3. **Read coordinates against the full screenshot.** Positions are given in the pixel space of the full screenshots you return. This stays true after a `zoom`. Those screenshots must already fit the model's image limits when you send them.
4. **Build one `tool_result` per call.** Every result repeats `"toolset_name": "computer"`. An image is needed only for `screenshot` and `zoom`. For the other members, the text `OK` is enough.
5. **Send the results together.** They all go in the next `user` message.

A turn with a click, some typing and a screenshot therefore produces three results, and only the last one holds an image.